A people analytics lead is tired of producing reports that are read once and forgotten, and she is comparing AI tools for slide decks and small internal tools. Pendo, a product analytics company, has reported on both points. According to its Chief AI Officer, Zain Lakhani, Pendo found that Claude Code produces higher fidelity outputs than alternatives for presentations and internal tools. This is Pendo's own finding, given in Anthropic's customer Q&A with the company. Lakhani also described what happens to the work afterward: Pendo employees build web pages and dashboards that get deployed and shared internally. "These aren't one-off analyses," he said. "They stick around."